**Q: I'm new to the litigation-legal plugin in Anthropic's claude-for-legal repository. Once `/demand-draft` has written my demand letter, is it finished, or does something else happen?**

One more step follows. After drafting the letter and writing the post-send checklist, the `/demand-draft` skill tells Claude to assess the demand's materiality using a heuristic, a short rule of thumb that yields a default answer of material or immaterial. The skill then has Claude offer to create a tracked matter, meaning an entry for the dispute in the plugin's matter log. That log is the file `~/.claude/plugins/config/claude-for-legal/litigation-legal/matters/_log.yaml`. The order is fixed: the draft and the checklist come first, and the materiality assessment and the offer come after both. You choose whether to accept the offer.